**`opentelemetry-sdk` and `opentelemetry-exporter-logging` in Java**

`io.opentelemetry:opentelemetry-sdk` and `io.opentelemetry:opentelemetry-exporter-logging` are the two dependencies that a Java application adds when it traces the Anthropic SDK and doesn't use the OpenTelemetry SDK yet. Together they provide the OpenTelemetry SDK and a console exporter, which prints spans, the records of the SDK's requests and of the tool runner's tool uses. Both go into the build at the latest version listed on Maven Central.